A school office manager usually remembers his AI tool only after he has finished a job by hand. At other times he delegates something tiny and realizes he could have done it faster himself. He wants a way to decide before he begins. Anthropic's on-demand webinar "Claude Cowork in an Hour: Where do I start?" lists two items for this problem. The first is a quick framework for picking the next task: what is worth handing off to Claude Cowork, what is faster to do oneself, and how to tell the difference before starting. The second is one question to ask before starting any task, which Anthropic says is there "so Claude Cowork becomes the default instead of the afterthought." The framework speaks to his sorting problem and the question to his habit of forgetting, and both are taught within the one-hour session.